**Letting Claude Code edit sibling packages through settings**

To work from `packages/api/` while also reading and editing `packages/shared/` and `packages/web/`, record the two siblings in a Claude Code settings file. They lie outside the working directory, so `packages/api/.claude/settings.json` has to name them:

```json
{"permissions": {"additionalDirectories": ["../shared", "../web"]}}
```

The key doing the work is `additionalDirectories`, and it belongs inside the `permissions` object. Each entry is a directory beyond the working directory that Claude gains read and edit access to.